**`running` status and the runtime clock**

`running` is the session status during which session runtime accrues in Claude Managed Agents (beta). With async tools, the status also covers stretches where the agent does nothing except wait for a script it wrote or for a call that the server executes, so those stretches count. A call that waits on your client is treated differently: after all other work has ended and the session is idle, it adds no runtime.